After adding a trusted bucket, domain, or source control org to `autoMode.environment` and saving the settings, the next step is to check that Claude Code's auto mode rules actually contain the new entries. Those rules guide the classifier that reviews tool calls in auto mode. The command that confirms the entries are included is `claude auto-mode config`.